**Two agents, one protected MCP server, two declarations**

A triage agent and a reporting agent both call `https://mcp.example.com/tickets`, which an authorization server protects. Their developer repeats the setup for each of them: the MCP server is declared on the agent itself, together with its toolset and that exact URL. The session is the wrong place for it, and the `auth` field stays absent. This is the first developer step for workload authorization grants, the beta feature of self-hosted Claude Managed Agents that gets an OAuth access token per agent in place of a token you supply.